**Q: Isn't `messages.parse()` always the recommended call for schema-shaped replies? I'm adding web search to a TypeScript request for Claude Opus 5.6.**

It is the usual recommendation for Claude API structured outputs, but server tools such as web search are the exception. In the TypeScript and Python SDKs, `messages.parse()` reads the first `text` block of the response, while the JSON is read from the last `text` block.

For this request, call `messages.create()` and pass your schema in `output_config: {format: {...}}`. Then check `stop_reason`, and at `end_turn` parse the last `text` block in `content` yourself, reading values by key. Note also that on Claude Opus 5.6 and Claude Sonnet 5.6, web search works with structured outputs but the JSON carries no citations.